`failed` and `canceled` are the two dream statuses that leave an incomplete output memory store behind. In Claude Managed Agents, a dream (research preview) writes its curated memories to a new store, separate from the input store. If the run hits an error or is canceled, that output store persists as-is, holding whatever was written before the stop. You can open it to inspect the partial contents. When it has no further use, clean it up yourself through the Memory Stores API.